Searching, retrieving, creating and standardizing APIs are the actions named by six tools in a Claude marketplace listing. Search and retrieval appear as `search_apis_and_domains` and `get_api_definition`. Creation appears as `create_or_update_api` and `create_api_from_prompt`, while standardization appears as `scan_api_standardization` and `standardize_api`. These API tools are part of Swagger, which carries the tagline "Build, govern, and document APIs" on claude.com.